**Creating the credential for the Claude Tag BigQuery connector**

The Claude Tag BigQuery connector authenticates with a service-account key that an admin makes in Google Cloud. There are two steps. First, create a dedicated service account for the agent, in the Google Cloud project that holds the BigQuery data. Second, create a JSON key for that service account. The JSON key file is what later gets pasted into the connector's connect form.